Workload authorization grants give an agent in Claude Managed Agents a way to reach an MCP server with an access token issued to the agent's own identity. Anthropic sends the grant, a short-lived JWT, to the token endpoint of the OAuth authorization server. The team running the MCP server configures that authorization server to verify the grant and respond with an access token. The feature is in beta on the Claude API and available by request.